Three chores sit on the backlog of a nonprofit that runs a grant-writing assistant on Claude. One resource has a misleading Terraform address, another is being handed to a partner team that will manage it elsewhere, and the production workspace should survive any careless plan. None of these should archive anything.

For configurations that use the Anthropic Terraform provider, each chore has its own construct:

* For the misleading address, write a `moved` block, which changes a resource's address. It can't change the resource's type; trying that stops the plan with `Unable to Move Resource State`.
* For the handover, write a `removed` block containing `lifecycle { destroy = false }`, so that Terraform stops managing the resource without archiving it.
* For the production workspace, and anything else a mistaken plan must never archive, add `lifecycle { prevent_destroy = true }`.